Sofia administers her firm's Microsoft Foundry resource. She copied a snippet for removing a skill revision that authenticates with `Authorization: Bearer`, and she wants the form meant for her platform before she adds it to a runbook.

On Microsoft Foundry, the Claude API's Delete Skill Version request (beta API reference) carries the key in a header named `api-key`. The host is built from the Foundry resource name, and the path begins with `/anthropic`:

```bash
curl https://$ANTHROPIC_FOUNDRY_RESOURCE.services.ai.azure.com/anthropic/v1/skills/$SKILL_ID/versions/$VERSION \
    -X DELETE \
    -H 'anthropic-version: 2026-10-21' \
    -H "api-key: $ANTHROPIC_FOUNDRY_API_KEY"
```

Her runbook tells operators to set four variables: `ANTHROPIC_FOUNDRY_RESOURCE` for the resource name, `ANTHROPIC_FOUNDRY_API_KEY` for the key, `SKILL_ID` for the skill's unique identifier, and `VERSION` for the version ID of the skill version to delete.